OAuth Client ID Metadata Documents let an OAuth client use an HTTPS URL as its client identifier. The URL points to a JSON document that contains the client's metadata. SEP-991, a Model Context Protocol (MCP) proposal created 2025-07-07, proposed adopting them as an additional client registration mechanism for MCP, following the specification in draft-parecki-oauth-client-id-metadata-document-03. SEP-991 is now a Final historical record, and the current MCP specification holds the authoritative requirements.